# Which MCP TypeScript SDK Example to Open

The modelcontextprotocol/typescript-sdk repository keeps runnable examples under `examples/`, each consisting of a server and a client. The Node/TypeScript SDK v2 guide in the mcp-builder skill of Anthropic's anthropics/skills repository maps common needs of an MCP (Model Context Protocol) server to these examples. The questions below follow that mapping.

**Does a tool run for a long time?** Open `streaming`, which reports progress, sends log messages and handles cancellation in long-running tools.

**Does the server need something from the user partway through a call?** That pattern is called elicitation, and the `elicitation` example shows how to ask for input mid-call.

**Should subscribed clients hear when resources change?** The `subscriptions` example notifies them.

**What kind of authorization is needed?** Three examples apply:
- For OAuth login through the authorization code flow, use `oauth`.
- For machine-to-machine OAuth based on client credentials, use `oauth-client-credentials`.
- When different tools must require different scopes, use `scoped-tools`.

**Where will the server run?** Two examples, `hono` and `bearer-auth-web`, demonstrate serving on Hono or on another web-standard runtime.

**Is the deployment a sessionful, 2025-era HTTP one?** Both `standalone-get` and `sse-polling` run deployments of that kind.

**Is an overview of everything wanted?** The `todos-server` example gathers every server feature in one reference server.

Each example sits at a URL of the same form. The streaming pair, for instance, is at `https://github.com/modelcontextprotocol/typescript-sdk/tree/main/examples/streaming`.